An invoice-sorting tool on the Claude API marks each invoice as overdue or not. Its developer digs into a disappointing test run and finds two habits in the scoring script. Requests that died on a network fault were counted as wrong answers, and blank outputs were recorded as "not overdue".

These are two known eval defects: infrastructure errors scored as failures, and "no answer" conflated with "negative". An audit of a Claude API eval ranks findings by severity, and both belong at the top level, because they are likely to make the reported numbers actively misleading. They lead the report, ahead of issues that add noise or limit generality without flipping conclusions. The developer cites the function and case IDs involved. Where the remedy is a small change, such as adding a `status` field, the developer makes it.